# Post-incident notes: the project with no delete event

**What happened.** A nightly export built on the Claude Compliance API began failing for one project ID. The project detail, attachments, and collaborators endpoints each returned HTTP 404 with this body:

```json
{
  "error": {
    "type": "not_found_error",
    "message": "No project is found with the provided id."
  }
}
```

All three endpoints use that wording for a missing project. The other wording, `No project found with provided id, or it has already been deleted.`, comes from `DELETE /v1/compliance/apps/projects/{project_id}`, which the export never calls.

**What we checked.** The fix for this 404 is to reconcile the ID against recent `claude_project_created` and `claude_project_deleted` activities. That works because the Activity Feed continues to expose a project's lifecycle events after the project itself is gone. We found the creation event, which confirmed that the ID was real. We found no deletion event.

**The wrong conclusion.** The first responder reasoned that a project with no `claude_project_deleted` activity must still exist. The feed doesn't support that inference: when an organization's retention policy deletes a project, no `claude_project_deleted` activity is recorded.

**The opposite wrong conclusion.** A second engineer treated the 404 as proof of deletion. The error does mean that the ID does not exist or has been deleted in the usual case, but the API doesn't return every project in the new projects experience, and a project that still exists can return this 404.

**What we changed.** The export now labels such a project "created, unreadable, no delete event" and lists both explanations for the person who reviews it.